# How to request a refund for a paid Claude plan

Start by checking whether your payment can be refunded at all. Payments for paid Claude plans are non-refundable, with three exceptions: what Anthropic's Consumer Terms of Service expressly provide, what the law requires, and cases of fraud. Customers in the European Economic Area (EEA) and the United Kingdom (UK) may receive a refund within 14 days of purchase. That refund is prorated according to use, and the option may be available in Settings.

For a payment that the Terms of Service define as refundable, use the support messenger inside your Claude account:

1. Log in and click your initials or name in the lower left corner.
2. Select "Help" from the menu, then select "Get help."
3. Open the messenger on the right side of the window.
4. Click the "Send us a message" button.
5. Click "Accept," then choose "Claude Refund Request."
6. Select your refund reason from the options shown.
7. Follow the prompts, which check whether you are eligible.
8. If you are eligible, stay in the messenger to cancel the plan and receive the refund.

Before finishing step 8, consider your monthly API credits if you have claimed them on a Max, Ultra, or Team plan. Refunding the plan stops new credits from arriving. The credits you already hold remain usable until they expire, but they can't be refunded.

These steps can't refund a subscription paid for on Claude for iOS, because only Apple can refund an App Store charge.